Where do the certificate authority (CA) and the server certificate end up when the tunnel stack generates them for you? For a Claude Enterprise MCP tunnel installed with Helm and an Owner's setup token, the setup component is the first thing that the install runs, and it writes both into the `mcp-tunnel` Secret. That location has a consequence. Each person or process with permission to read Secrets in the install's Kubernetes namespace can also read the CA key. If the key must stay out of the deployment, "Your own server certificate" is the option that fits.